**I already have an Admin API key for my Claude organization. I'll just send it as `x-api-key` to create Workload Identity Federation service accounts, right?**

No, that won't work. The Workload Identity Federation (WIF) part of the Claude Admin API, meaning the federation and service-account endpoints, does not accept Admin API keys. The `x-api-key` pattern shown in other Admin API examples doesn't apply to these calls.

Authenticate with an OAuth bearer token that has the `org:admin` scope. At a terminal, sign in with the `ant` CLI and export the token:

```bash
unset ANTHROPIC_API_KEY
ant auth login --profile admin --admin
export ANTHROPIC_AUTH_TOKEN=$(ant auth print-credentials \
  --profile admin --access-token)
```

Unsetting `ANTHROPIC_API_KEY` matters, because the SDK and the CLI use the key and not the token while it is set. Automation obtains a federated token through an `org:admin` federation rule created in the Claude Console.